Every morning, the scheduling agent at Kofi's clinic tries to update the same shared calendar, gets refused for missing permissions, and sends the receptionist through sign-in once more. It never works, and the agent forgets each failure by the next request.

The agent connects to a Model Context Protocol (MCP) server over HTTP and uses step-up authorization, meaning it requests a new access token with more scopes after a scope error. The MCP authorization specification (version 2026-07-28) gives two recommendations for this case. Clients SHOULD implement retry limits, and they SHOULD track scope upgrade attempts. The purpose is to avoid repeated failures for the same resource and operation combination.

Kofi adds a limit on retries and records each upgrade attempt against the pair it concerned, here the calendar resource and the update operation. When that pair has already failed, the agent stops starting new sign-in prompts for it.